**What Anthropic's advanced browser driver example covers**

*Before I study it: what does the `MyBrowser` example actually include, and which pieces are mine to supply?*

`MyBrowser` gathers the main parts of writing a driver for the beta browser toolset (Anthropic Python and TypeScript SDKs) into one subclass of `BetaAbstractBrowserToolset20260801`. It implements three members, `navigate`, `screenshot` and `left_click`, plus `_browser_state` (`browserState` in TypeScript), the state report that every driver needs. The example runs with the tool runner and early start, which can begin a call while Claude's response is still streaming.

You supply `backend`, which stands for your own wrapper around a browser automation library such as Playwright. The URL policy shown is only an example. Members that a driver leaves unimplemented are sent to the API as disabled.